`BetaWorkspaceRateLimitType` is the rate limiter type used by the Claude API's beta workspace rate limits endpoints. It takes one of nine possible string values. Three of them are `"fast_itpmca"`, `"fast_otpm"` and `"input_tokens_per_minute"`, and the API reference writes the definition like this:

```
BetaWorkspaceRateLimitType = "fast_itpmca" or "fast_otpm" or "input_tokens_per_minute" or 6 more
```